If people in an organization keep being asked to reconnect Microsoft 365 in Claude, compare the rhythm of those prompts with the normal 90-day expiry. Prompts that come back on a regular cycle, far more often than every 90 days, usually point to a setting in the Microsoft Entra tenant. For Claude's Microsoft 365 connector, the likely cause is a Conditional Access policy that enforces sign-in frequency.